Kensho Grounding `search` is one of the two data sources that the `earnings-preview-single` skill permits; the skill is part of the partner-built S&P Global plugin in Anthropic's anthropics/financial-services repository. According to the skill, every `search` result includes a source URL for the underlying article, report or data page. The skill marks capturing these URLs as critical and tells Claude, "You MUST record the URL alongside each finding."